**Where Zoom OAuth material is filed in the Zoom plugin**

A developer working on Zoom authentication may need an explanation of an idea, code that runs, a guide to fixing a failure, or a lookup table of error codes and scopes. Those four needs map to four directories: `concepts/`, `examples/`, `troubleshooting/` and `references/`, in that order. The last one covers OAuth error codes along with both scope types, classic and granular. All four sit under `oauth/` and belong to `zoom-oauth`, a skill of the partner-built Zoom plugin in Anthropic's knowledge-work-plugins repository.